**Plug or rule: two TRES Finance mutations compared**

A reconciliation gap in TRES Finance is the calculated ledger balance minus the historical balance. The tres-recon-gaps skill in the TRES Finance plugin for Claude Code resolves one either with a one-time plug or with an auto gap-fill rule. Each has its own GraphQL mutation, and the two differ in arguments and results.

| | One-time plug | Auto gap-fill rule |
|---|---|---|
| Mutation | `createPlug` | `createReconciliationGapFillRule` |
| Asset | `assetId` (ID!), `assetIdentifier` (String!) | `assetId` (String!) |
| Wallet | `belongsToId` (ID!), `thirdPartyIdentifier` (String!) | `internalAccountId` (Int!) |
| Time | `timestamp` (DateTime!) | `startDate` (Date!), `endDate` (Date!), `interval` (Interval!) |
| Other arguments | `hash` (String!), `platform` (Platform!), `amount` (Float!), `direction` (Direction!) | `name` (String!) |
| Fields read back | `transaction { id identifier platform timestamp }` | `success`, `message`, `ruleId` |

The plug carries an explicit amount and direction at a single timestamp. The rule carries no amount argument; it names an asset, an account, a date range and an interval, which is one of `DAILY`, `WEEKLY` or `MONTHLY`.

Several rule values come with defaults or conversions. The skill pre-fills the name as `Auto gap-fill · <asset> · <wallet>`, and the user can edit it. Dates are ISO strings such as `"2026-04-07"`, and `endDate` defaults to 2 years from today. The rule's `assetId` is `asset.key`. Since `internalAccountId` must be an integer, the skill converts the wallet id with `parseInt(belongsTo.id)`.